Kenji copied the configuration file his company installs on laptops and pasted it into the web console, expecting identical behavior. The default model, the pre-approved commands, and the minimum version requirement had no effect.

The JSON on the Enterprise Admin Console's **Claude Code** page uses the same format as `managed-settings.json`, but Claude Code applies only a fixed list of its settings and ignores the rest. Ignored settings include `permissions.allow`, `permissions.defaultMode`, `model`, `forceLoginOrgUUID`, `requiredMinimumVersion`, and `cleanupPeriodDays`, which accounts for all three of Kenji's surprises.

Claude Code also ignores a switch that loosens a limit. An entry such as `disableWorkflows: false` does nothing, whereas `disableWorkflows` set to `true` is applied. Kenji should compare each pasted key against the settings that Claude Code applies from the console JSON, such as `permissions.deny`, `permissions.ask`, and `deniedModels`.